**`claudeCode.showFixActions`**

The `claudeCode.showFixActions` setting controls the **Fix with Claude Code** action in the Claude Code VS Code extension. It defaults to `true` and requires extension v2.1.331 or later. While it is on, the action appears on editor errors, on warnings and on failed tests. Selecting the action places a fix request in the prompt box.